Someone who wants to ask legal questions inside Claude and receive grounded answers with citations can find a plugin for that purpose on the Claude marketplace. The plugin is called Legora. According to its marketplace entry, it makes Legora's legal intelligence available within Claude, so the answers to legal questions come with citations attached.